**A claude.ai project moved departments, so we retagged it from `CC-2075` to `CC-4410` in Claude Enterprise. Why does the report still show last month's spend under `CC-2075`?**

That is the expected result. With project tags, a beta feature of Claude Enterprise, usage in a project counts toward whichever value the project held at the moment the usage occurred. Last month's activity happened while the project's `cost_code` tag key (the category you report on) was set to `CC-2075`, so it stays in that total. Usage that happens while the project carries `CC-4410` counts toward `CC-4410`. Timing matters for the same reason on a first tag: a project tag counts in reports only from the time you set it.